Remote sessions form one of two session families in Anthropic's Compliance API, and the remote session endpoints return them. The family covers Cowork sessions that run in the cloud, Claude Tag sessions started in Slack, and sessions in the new projects experience; coverage of the last two is in beta. These endpoints serve Claude Enterprise content only. Two cautions apply to the transcripts: they do not include every message that Claude received, and a message with the `user` role is not always from a person.